**Packing a question, a code request and extracts into one text block**

Three pieces travel to Claude Opus 5.5 in a single string: the user's question first, a request for matplotlib code next, and last the merged output of the Claude Haiku 5.5 sub-agents (the helper models that read the PDFs), placed under the heading "Extracted Information:". The whole string fills the only text content block of the only message, which has the `user` role. With the Anthropic Python SDK the shape is:

```python
messages = [{"role": "user", "content": [{"type": "text", "text": ...}]}]
```

The Claude Cookbook builds its synthesis prompt this way in "Using Haiku as a sub-agent," published March 13, 2024.